Configuration and instructions for a Claude Managed Agents agent can live together in one markdown document. Settings go at the top as YAML frontmatter, and the prose telling the agent what to do follows as the body. The Field monitor quickstart takes this approach, with the frontmatter keys `name`, `description`, `model`, `mcp_servers`, `tools` and `metadata`. That file is `agent.md`, abbreviated here:

```markdown
---
name: Field monitor
description: Scans software blogs for a topic and writes a weekly what-changed brief.
---

You track a fast-moving technical field. Given a topic and a lookback window (default 7 days):
```